Anthropic's Grafana case study reported that Claude consistently showed superior performance on the requirements of observability data, from understanding database queries to generating accurate visualizations. The main models in Grafana Assistant, the multi-agent assistant from Grafana Labs, were Claude Sonnet 3.7 and Claude Haiku 3. The case study also found the model family approach particularly valuable, because it let Grafana optimize for deep technical analysis and for quick responses depending on the use case.